**I'm writing types by hand. What comes back when the Claude Tag channel setup request succeeds?**

A 200 response from Set Up Slack Channel (`POST /v1/organizations/claude_tag/slack_channels`, beta Claude Tag API) is one object with `type: "slack_channel"` and six more fields. `id` is the channel's identifier, starting with `slch_`. `created_at` and `updated_at` are date-times. `settings` holds the setting values, `slack` holds Slack's `channel_id` and `workspace_id`, and `sources` names the settings level each value comes from.

When a setting comes from the channel itself, its entry in `sources` has this shape:

```json
"enabled": {
  "slack_channel_id": "slack_channel_id",
  "type": "slack_channel"
}
```

The `slack_channel_id` there is the `slch_` identifier, which differs from Slack's own `channel_id` in the `slack` object.